**Briefing: Web Setup Issues in the Zoom Plugin's Meeting SDK Reference**

**Background.** The Zoom plugin is a partner-built Claude plugin kept in Anthropic's knowledge-work-plugins GitHub repository. Within its meeting-sdk skill sits a troubleshooting reference for the Zoom Meeting SDK across every platform. It treats failed joins, authentication, video and audio, and gives web-specific issues their own group. This briefing covers four of those web items.

**Missing headers.** A SharedArrayBuffer error is attributed to headers that the page lacks. The remedy is to add COOP/COEP headers.

**Wrong container.** A component that fails to render may be attached to the wrong container, and the element to inspect is `zoomAppRoot`.

**Mismatched distribution.** The message `ZoomMtgEmbedded is undefined` arises when a page loads the SDK from the CDN but calls the Component View API, Component View being one of the SDK's two web modes alongside Client View. The CDN supplies `ZoomMtg`, while `ZoomMtgEmbedded` has to come from npm.

**Host app still visible.** For Client View, the reference offers CSS that hides the developer's own app once the meeting starts and sets a black page background. Both rules key on a `meeting-active` class on the body, and `.your-app` stands for the app's own element:

```css
body.meeting-active .your-app { display: none !important; }
body.meeting-active { background: #000 !important; }
```